**Is INC-2040 in the oncall-kit repo a real Anthropic outage? It has an engineer's name and a date, so I assumed it was.**

No. The file `test-fixtures/corpus/threads/INC-2040.md` in Anthropic's GitHub repository `anthropics/oncall-kit` is a test fixture, meaning sample data made up for testing, and its heading says so: "INC-2040 — 2026-06-20 (FICTIONAL — test fixture)". The thread imitates the shape of an on-call incident. An alerts bot reports `deploy-error-rate` firing, a responder named Dan Kovac investigates, names a root cause ("rollback itself failed: schema already migrated"), records the fix as "fixed-forward", and resolves the incident at +57m with metrics back to baseline. The person, the date and those details are all invented, so none of it describes a real event.